**Someone told me Jamf only used Claude Cowork for performance reviews. True?**

Performance reviews were the starting point, but Jamf went further. Anthropic's post of April 9, 2026 reported that Jamf used Claude Cowork to turn a seven-facet performance review into a 45-minute guided self-evaluation. After that, Jamf built similar workflows for two other areas, vendor reviews and incident response. Anthropic listed Jamf alongside Zapier and Airtree as examples of how organizations use Cowork.